# How to Set Up Claude for Google Docs, Sheets, and Slides

These steps reflect Anthropic's October 6, 2026 announcement, when both the Claude for Google Workspace add-on and the Google Docs, Sheets, and Slides connectors were in beta. The add-on puts Claude in a sidebar next to an open Google file. The connectors let Claude create and edit Google files from a Claude chat.

**To install the add-on yourself**

1. Get Claude for Google Workspace from the Google Workspace Marketplace.
2. Open a file.
3. Go to Extensions > Claude > Open Claude.

**To deploy the add-on as an admin**

Use the Google Admin console, where you can deploy it to your domain or to selected groups. If your organization is on an Enterprise plan, controls such as the Compliance API, customer-managed encryption keys (CMEK), and OpenTelemetry audit export cover the add-on as well.

**To decide how much Claude does on its own**

The add-on starts in "Ask before edits" mode, the default. Every change arrives as an approval card with a summary, and Claude makes the edit only after you approve it. In the other mode, "Accept all edits", Claude works through the task and applies its changes without stopping.

**To edit Google files from Claude**

Turn on the Google Docs, Sheets, and Slides connectors. Team and Enterprise plans have a prior step: an owner or primary owner needs to enable the connectors first.